Rewriting two thousand help-center articles in a new house style is more than a Claude agent can finish in one sitting. Each fresh session currently begins by rereading a sprawling activity log to work out which articles are done, spending much of its context before any rewriting starts.

For agents that span multiple sessions, the thing to design is the state artifacts, the records one session leaves for the next. They should be built so that context recovery is fast when a new session starts. Here that might mean a brief list of finished articles, the next one due and the style decisions made so far, replacing the raw log.

On Claude Platform, the memory tool's multisession pattern walks through a concrete approach to this. Anthropic's engineering article "Effective harnesses for long-running agents" is related reading for the same problem.